`aws-external-anthropic.{region}.api.aws` is the base URL of Claude Platform on AWS, and it serves the Claude API at `/v1/{endpoint}`. The two Amazon Bedrock offerings have their own hosts and API surfaces:

```
Claude Platform on AWS
  aws-external-anthropic.{region}.api.aws   /v1/{endpoint}
Amazon Bedrock (bedrock-mantle)
  bedrock-mantle.{region}.api.aws           /anthropic/v1/messages
Amazon Bedrock (bedrock-runtime)
  bedrock-runtime.{region}.amazonaws.com    Converse / InvokeModel
```

On `bedrock-mantle` the surface is the Messages API, and on `bedrock-runtime` it is Bedrock Converse or InvokeModel.